A firmware team's toolchain is installed only on a shared Linux build server. New hires keep starting coding sessions on their Windows laptops, sometimes inside WSL, and then report that nothing compiles. Hamid, the team's administrator, has been pasting a reminder into the group chat every week.

Claude Desktop on 3P (third-party) can enforce the rule for him. The boolean managed key `disableDesktopLocalSessions` ("Disable local Code sessions", since version 2.42304.0) turns off sessions of Code, the app's coding surface, that run on the device, WSL included. Code then offers only remote environments such as SSH. Hamid sets it to `true` and also lists the build server in `sshHostAllowlist`, since Code has nowhere to start a session while that list allows no host.

The key has limits: chats and tasks still run on the device, and Claude Code started from a terminal ignores it.